**Where the Purview label ID sits in Compliance API JSON**

A Microsoft Purview sensitivity label, such as Confidential, has an ID, and eligible Claude Enterprise organizations can obtain that ID for uploaded files in a beta that Anthropic announced on Dec 9, 2026. Anyone reading the JSON from the Compliance API finds the label ID in one named field, which the announcement's illustration highlights: `purview_sensitivity_labels`.